**What does a good tracked change look like in the XML, compared with a bad one?**

The docx skill in Anthropic's November 2025 article on creating Skills shows both, changing "30 days" to "60 days". In Word's XML, `<w:del>` marks a deletion, `<w:ins>` marks an insertion and `<w:r>` is a run of text.

```python
# BAD - Replaces entire sentence
'<w:del><w:r><w:delText>The term is 30 days.</w:delText></w:r></w:del><w:ins><w:r><w:t>The term is 60 days.</w:t></w:r></w:ins>'

# GOOD - Only marks what changed, preserves original <w:r> for unchanged text
'<w:r w:rsidR="00AB12CD"><w:t>The term is </w:t></w:r><w:del><w:r><w:delText>30</w:delText></w:r></w:del><w:ins><w:r><w:t>60</w:t></w:r></w:ins><w:r w:rsidR="00AB12CD"><w:t> days.</w:t></w:r>'
```

The bad edit deletes the whole sentence and inserts it again. The good edit deletes only "30", inserts only "60", and keeps the original runs for the words that did not change.